**Why does an MCP tunnel need my CA certificate at all?**

I'm new to this. I see there's a step for registering a CA cert on a tunnel, but I don't get what Anthropic does with it.

**Answer:** Anthropic uses it as the reference for checking your gateway. When Anthropic terminates the tunnel's inner TLS session, it verifies the gateway's server certificate against the CA (certificate authority) certificate that you registered for that tunnel.

What you upload is the CA's public certificate, with no private-key material included. In the Claude Admin API, the beta endpoint `POST /v1/organizations/tunnels/{tunnel_id}/certificates` performs the registration. That endpoint is deprecated and will be removed after a migration window, so new integrations should use `/v1/tunnels` on the Claude API.